A support team lead is writing a prompt template that sends customer complaints to Claude through the Anthropic API for summarizing. The raw tickets include names, phone numbers and home addresses, none of which the summary needs, and she is deciding whether stripping them out is worth an extra step.

Anthropic's stated position points toward removing them: it encourages its users not to use its products and services to process personal data. This is one of the steps Anthropic lists for minimizing the privacy impact on individuals, alongside not accessing password-protected pages and performing due diligence on licensed data. The encouragement stands even though Anthropic does not train on commercial chats or coding sessions unless a customer joins the Development Partner Program, reports materials as feedback or explicitly opts in. She adds a step that drops those fields before the ticket text is sent.